**I grepped our Java service for `guest_policy` and found nothing, though it definitely sets Claude Tag's guest behavior. What should I search for?**

Search for `guestPolicy`. The three multi-word settings of the Claude Tag API (beta, Claude Enterprise organizations only) are spelled differently from one SDK to another:

| Setting | Java | PHP | C# and Go |
| --- | --- | --- | --- |
| `environment_id` | `environmentId` | `environmentID` | `EnvironmentID` |
| `guest_policy` | `guestPolicy` | `guestPolicy` | `GuestPolicy` |
| `reply_mode` | `replyMode` | `replyMode` | `ReplyMode` |

Java and PHP agree on two of the three. They differ on the environment setting, where Java ends in `Id` and PHP ends in `ID`, so a case-sensitive search across both codebases needs both spellings.